**A teammate told me that when our Zoom App's panel comes up empty, the first thing to look at is the list of allowed domains. Is that actually the recommended first move?**

Yes. The Zoom Apps SDK 5-Minute Preflight Runbook, part of the partner-built Zoom plugin in the anthropics/knowledge-work-plugins repository, names the domain allowlist as the first check when an app panel is blank or refuses to load.

A Zoom App needs the exact domains it uses on that allowlist, and this applies to both development and production domains. Compare the domains your app actually uses in dev and in prod against what is allowlisted, and add any that are absent before moving on to other causes.